Cloud vendor alone does not tell a developer whether image input to Claude is limited to base64. That limit is stated for Amazon Bedrock, Amazon Bedrock (bedrock-runtime) and Claude Models on Google Cloud (Google managed), and for no other platform. Claude Platform on AWS and Claude Models on Google Cloud (Anthropic managed) carry no special notes, and neither do Microsoft Foundry and the Claude API. On all of these platforms, the feature in question, vision, has stable availability.